**What to verify when the client's ID is a web address**

Ingrid reviews code for a team shipping a parcel-tracking connector for Claude. A pull request accepts a URL as the calling app's identity and redirects wherever the request says. She needs a checklist before approving it.

The team identifies Claude through a Client ID Metadata Document (CIMD), meaning Claude's `client_id` is an HTTPS URL that serves its registration details. Their `/authorize` endpoint should:

- Fetch the `client_id` URL.
- Confirm that the document's own `client_id` field equals that URL.
- Compare the requested `redirect_uri` exactly with the document's `redirect_uris`. Loopback URIs such as `http://127.0.0.1/…`, `http://[::1]/…`, and `http://localhost/…` are the exception and are matched with the port ignored, since Claude Code binds an ephemeral port at runtime.

As an optional extra rule, the endpoint can require non-loopback `redirect_uris` to share the origin of the `client_id` URL.